**Spend limits and rate limits on the Claude API**

Anthropic constrains an organization's use of the Claude API in two ways. A *spend limit* sets the highest monthly cost that the organization can incur for API usage. A *rate limit* sets the largest number of requests that it can make over a defined period of time. The first is a matter of dollars per month, and the second is a matter of request volume over time.

Both exist to mitigate misuse and to manage capacity. They also reduce unintentional overspend and keep the distribution of resources fair among users, and they are designed to disturb common usage patterns as little as possible. Each figure is a ceiling on allowed usage. It is not a guaranteed minimum, so a published limit should not be read as a promise that the full amount is always available.

Service-configured limits are enforced at the level of the organization. On top of those, an organization can set user-configurable limits for its own workspaces.

The values that apply depend on the organization's *usage tier*, a level that defines its limits. Placement is automatic and rests on usage history and account standing. As an organization keeps using the Claude API, it can move up to a higher tier over time. An organization that is new, or that has little history so far, may begin in the Evaluation tier. Limits there sit below the standard published ones, as part of how Anthropic prevents fraud and abuse, and they rise automatically as usage history accumulates.